**Product Pricing for Etsy: what's in it?**

The Claude marketplace listing for Product Pricing for Etsy shows one connection and five skills. The connection is Makebox, which connects to `mcp.makebox.ai`. Each of the five skills handles a different kind of seller question:

- `calculate-etsy-fees`, for the fees and profit on an order
- `explain-etsy-bill`, for the charges on an Etsy payment account or monthly statement
- `free-shipping-price`, for a price that has shipping included
- `offsite-ads-check`, for the effect of the Offsite Ads fee on profit
- `price-for-target-profit`, for the price that earns a chosen profit or margin